Someone deciding whether to install a Claude Code plugin usually wants to know what it will add and roughly how much context it will cost. Claude Code answers both questions ahead of installation, listing the items to be installed and estimating the context cost. In the same place it states that the contents of third-party plugins are not under Anthropic's control. All of this information appears in the plugin's details.